Follow a single request through an application that calls Claude: there might be a model request, then a tool use. Each of those steps is called a span, and the record of the request's entire path is called a trace. A team can inspect this data in its current observability platform, because the Claude API and the Anthropic SDK trace with OpenTelemetry, a standard tied to no vendor and supported by most such platforms.